Marcus leads a support operations team whose new AI agent handles several kinds of tickets. It has been approved, and he has to decide whether to switch it on for everything on Monday.

Step 12 (Plan the rollout) of Anthropic's forward deployed engineering (FDE) agent playbook lays out three options: roll the agent out all at once, roll it out for certain case types first, or run a time-boxed pilot.

If Marcus chooses a phased rollout, the playbook tells him where to begin. He starts with the case types where the agent did best in production shadow mode and then widens the scope. Production shadow mode is the earlier step in which the agent runs on live cases alongside the current process without anyone acting on its outputs, while subject matter experts grade both on the same rubric. Those grades show which ticket types go first.